A structural-engineering firm has an agent that drafts load calculations and consults a second model for guidance along the way. The developer is upgrading the working model to Claude Fable 5.2 and would like to leave an older model, Claude Fable 5.1, in the consulting role.

That arrangement is the advisor tool on Claude Platform. The model doing the task is the executor, and the model it consults is the advisor. With Claude Fable 5.2 as executor, only two advisors are accepted: `claude-fable-5-2` and `claude-mythos-5-2`. The restriction is a breaking change from Claude Fable 5.1, so the advisor ID has to be updated together with the executor ID.

Claude Mythos 5.2 is available only to organizations verified through Anthropic's verification programs. Without that access, the firm sets both executor and advisor to `claude-fable-5-2`.